# Worked example: upgrading a desktop automation agent to Claude Fable 5.2

A Python agent fills in expense forms by operating a desktop. It calls Claude Fable 5.1 on the Claude API, declares the `computer_20251124` computer use tool, and uses the advisor tool, where the model doing the task is the executor and the advisor is named in its own `model` setting.

The first edit is the model ID:

```python
model = "claude-fable-5-1"  # Before
model = "claude-fable-5-2"  # After
```

That line starts the migration without completing it. Five review items follow, and the team walks through each for this agent.

1. **History edits.** The agent keeps `system` and `tools` fixed, only appends to `messages`, and returns assistant turns unmodified. Since it builds the array itself, the team still runs the migration guide's prefix check test.
2. **Model switches.** No router or fallback moves conversations to another model, so nothing needs checking here.
3. **Computer use.** A change is required. Outside Amazon Bedrock, Claude Fable 5.2 responds to `computer_20251124` with a 400 error, and this agent is on the Claude API. The team declares `computer_toolset_20260801` in its place.
4. **Advisor.** The executor is now Claude Fable 5.2, which accepts only two advisor values: `claude-fable-5-2` and `claude-mythos-5-2`. Claude Mythos 5.2 is limited to organizations verified through Anthropic's verification programs, and this team isn't one of them, so the advisor's `model` becomes `claude-fable-5-2`.
5. **Evals.** The expense-form suite is scheduled to run again on the new model.

Had the same agent been deployed on Amazon Bedrock, `computer_20251124` wouldn't have triggered the error in item 3.